By default, a shell command that Claude Code runs inside its Bash sandbox can read files in your home folder. You can restrict those reads, and reads in common mount points like `/mnt`, without cutting commands off from your working directories or from some files that Git and Claude Code rely on. On Claude Code v2.1.257 or later, the way to do it is to add the `permissions.blockReadsOutsideWorkingDirectories` key to a settings file with the value `true`.